**Where Claude Agent SDK hooks run**

Hooks, the callbacks that the Claude Agent SDK fires at points in the agent loop such as `PreToolUse`, `PostToolUse` and `Stop`, execute in your application process. They do not run inside the agent's context window, so they don't consume context. This sets them apart from tool definitions, each of which takes up context space. The behavior applies to agents built with either the Python SDK or the TypeScript SDK.